**I ship one codebase to Google-managed Google Cloud and to both Microsoft Foundry variants. Which Claude models let me use threshold compaction everywhere without branching on model?**

Seven models are listed on all three:

- Claude Opus 5.5, Claude Opus 5 and Claude Opus 4.8
- Claude Sonnet 5.6, Claude Sonnet 5.5 and Claude Sonnet 5
- Claude Haiku 5.5

The three offerings are Claude Models on Google Cloud (Google managed), Microsoft Foundry (hosted on Anthropic) and Microsoft Foundry (hosted on Azure). The Azure-hosted variant sets the limit, since those seven are its entire list. On each offering, threshold compaction (automatic summarization of older context once input tokens reach a trigger) is a beta feature of the Messages API that requires the `compact-2026-01-12` beta header.